The 3-statement-model skill, which Anthropic publishes in its anthropics/financial-services repository for populating linked Income Statement, Balance Sheet and Cash Flow templates, explains why it requires formulas instead of hardcoded (pre-computed) values. The model must flex when scenarios toggle or assumptions change. In the skill's words, "Hardcodes break every downstream integrity check silently."